To better understand the impact of Claude Code on its enterprise customers, Anthropic sponsored IDC to examine how four U.S. organizations use the coding agent across the software development life cycle. IDC estimated effects on developer time savings, software delivery speed, and code modernization. The resulting study is the IDC Business Value Solution Brief for Claude Code, and Anthropic shared its findings on December 3, 2026, in an article titled "Understanding the business value of Claude Code."